**Can someone post a complete federation rule for a Google Cloud service account calling the Claude API? I want to see every field in one place.**

Here is an example rule for Claude Platform Workload Identity Federation:

```json
{
  "name": "gcp-inference-worker",
  "issuer_id": "fdis_...",
  "match": {
    "audience": "https://api.anthropic.com",
    "claims": {
      "sub": "104892101234567890123",
      "email": "inference-worker@my-project.iam.gserviceaccount.com"
    }
  },
  "target": {
    "type": "service_account",
    "service_account_id": "svac_..."
  },
  "workspace_id": "wrkspc_...",
  "oauth_scope": "workspace:developer",
  "token_lifetime_seconds": 600
}
```

`issuer_id` identifies the registered Google issuer. The `match` block pins the audience plus two claims: `sub`, the Google service account's numeric unique ID, and `email`, its address. `target` names the Anthropic service account that the Google account is bound to. This example also sets a workspace, the `workspace:developer` scope and a 600-second token lifetime. Replace the `...` IDs and both claim values with your own.